Lukas writes tutorials and had created his own style for how Claude Code words its replies. While driving a session over Remote Control, he tried to switch to that style and received an error instead:

```
Custom output styles can't be selected over Remote Control or from a relayed message
```

The style he made is what Claude Code calls a custom output style, and the message describes a limit on where a request to select one can come from. Two channels are excluded. One is Remote Control, which Lukas was using. The other is a relayed message, so having the request passed along to the session that way produces the same error.

The wording is specific to custom output styles and to the act of selecting them. To choose his style, Lukas has to make the selection without going through either of those two channels.